**One project, two outcomes for the same setting**

A team leaving Claude Opus 5 runs both a Claude Managed Agents agent and direct Messages API calls on the Claude API, each asking for fast mode. The agent loses the setting outright. The direct calls may retain it when the new model offers fast mode, as Claude Fable 5.2 does at $16 USD per million input tokens and $80 USD per million output tokens, so costs get re-baselined. Their `fast-mode-2026-02-01` header is harmless but unnecessary on Claude Fable 5.2. The setting in question is `speed: "fast"`.